**Where in AWS would I look for a record of Anthropic's access to our EFS bucket?**

Check AWS CloudTrail. When you use an Amazon S3 bucket as customer-owned storage for Enterprise Frontier Safeguards (EFS, in beta), Anthropic reaches the bucket through roles that you created in your own cloud account. Each time Anthropic assumes one of those roles, your account's logs record it, and CloudTrail is where Anthropic's calls appear.

Because the record lives in your account, you can review it alongside your other AWS logs. This logging of role assumptions applies to the Amazon S3 setup, where roles are the way access is given.